**What does the Autodesk Fusion plugin for Claude actually do?**

The Autodesk Fusion plugin, listed in the Claude marketplace, lets you create, modify, and inspect CAD geometry in Fusion. It works through the Fusion MCP server, the component that connects Claude to a live Autodesk Fusion session. Over that connection, Claude sends tool requests and performs real-time modeling and command-based operations directly in Fusion. The plugin depends on Autodesk Fusion itself, so anyone who doesn't have the application needs to download it from Autodesk first. The listing's one-line summary reads "Create, modify, and inspect CAD geometry in Fusion".